**Checking a GKE cluster for the old Agent Sandbox API**

To learn whether self-hosted Claude Managed Agents sandboxes on Google Kubernetes Engine (GKE) must move to `v1beta1`, look for `v1alpha1` among the API versions that the cluster has stored. Four custom resource definitions of the Agent Sandbox add-on are involved, one under `agents.x-k8s.io` and three under `extensions.agents.x-k8s.io`. Each reports the versions in its `storedVersions` status field:

```bash
kubectl get crd sandboxes.agents.x-k8s.io -o jsonpath='{.status.storedVersions}'
kubectl get crd sandboxclaims.extensions.agents.x-k8s.io -o jsonpath='{.status.storedVersions}'
kubectl get crd sandboxtemplates.extensions.agents.x-k8s.io -o jsonpath='{.status.storedVersions}'
kubectl get crd sandboxwarmpools.extensions.agents.x-k8s.io -o jsonpath='{.status.storedVersions}'
```